To see which Claude API Message Batches exist, a Ruby program enumerates them instead of fetching a single one by ID. This suits a script that prints each batch alongside its processing status. The Ruby SDK call chains two methods, `list` followed by `auto_paging_each`, on `client.messages.batches`.

```ruby
client.messages.batches.list.auto_paging_each do |b|
  puts "#{b.id}: #{b.processing_status}"
end
```